The tool search tool on Claude Platform protects tool selection accuracy, meaning how reliably Claude chooses the right tool for a task. That ability degrades once more than 30–50 tools are available at the same time. On Claude 4.5 and later models, tool search loads only a focused set of relevant tools on demand, so selection accuracy stays high even when the full catalog contains thousands of tools.